# Decision guide: inline formatting, custom styles or built-in styles in `docx`

The `docx` JavaScript library offers several places to put formatting. The "DOCX Library Tutorial" (`docx-js.md`) in Anthropic's Resume Generator demo recommends custom styles over inline formatting for consistency.

**Is the paragraph a title or heading?** Override Word's built-in style by adding an entry to `styles.paragraphStyles` with its exact ID: "Title", "Heading1", "Heading2" or "Heading3". Then select it with the `heading` option. `HeadingLevel.TITLE` maps to "Title", `HeadingLevel.HEADING_1` to "Heading1" and `HeadingLevel.HEADING_2` to "Heading2".

```javascript
new Paragraph({ heading: HeadingLevel.TITLE, children: [new TextRun("Document Title")] })
```

**Does a paragraph look of your own recur?** Define a custom paragraph style under an ID that you choose, also in `paragraphStyles`, and name it in `style`:

```javascript
{ id: "myStyle", name: "My Style", basedOn: "Normal",
  run: { size: 28, bold: true, color: "000000" },
  paragraph: { spacing: { after: 120 }, alignment: AlignmentType.CENTER } }

new Paragraph({ style: "myStyle", children: [new TextRun("Custom paragraph style")] })
```

**Does a look for a few words recur?** Add a character style to `styles.characterStyles` and apply it to a `TextRun`, the object that holds a piece of text:

```javascript
new TextRun({ text: "custom char style", style: "myCharStyle" })
```

**Is the formatting written directly on the element?** That is inline formatting, and it comes at two levels. Layout options belong to the `Paragraph`, such as `alignment: AlignmentType.CENTER`, `spacing: { before: 200, after: 200 }` and `indent: { left: 720, right: 720 }`, with the runs listed in `children`. Character options belong to the `TextRun`: `bold: true`, `italics: true`, `strike: true`, `superScript: true`, `subScript: true`, `smallCaps: true`, `highlight: "yellow"`, `underline: { type: UnderlineType.DOUBLE, color: "FF0000" }`, plus `color`, `size` and `font`.